**Q: I've heard the `ai-readiness` skill only looks at finance and back-office automation. Does it ignore sales and operations?**

No, it covers both. Alongside back-office patterns, the `ai-readiness` skill in the private-equity plugin of Anthropic's anthropics/financial-services repository lists four revenue and front-office leverage points: RFP and proposal first drafts (a big lever if revenue is project-based), sales call summaries and CRM hygiene, customer support ticket triage and first-response drafting, and quoting for configured or complex products.

Its operations patterns depend on the sector. They are SOP and quality documentation generation, scheduling and dispatch for field services and logistics companies, and code generation and review for software portfolio companies.